# Scopes and inheritance in Claude Tag

On the Claude Tag admin page (`claude.ai/admin-settings/claude-tag`), most settings apply to a *scope*, meaning a Slack channel, a Slack workspace, or the whole organization. Every scope has a page of its own, reached from the **Channels** tab under **Claude's access**.

Two rules decide which value is in force. When a scope has no setting of its own, it inherits from its parent. When a channel does have one, it overrides the workspace's. Two channels in one workspace can therefore differ in connectors, models, and instructions.

Three settings shape what Claude works with:

- A **bundle** groups the connectors, domains, repositories, plugins, and instructions that Claude uses in whichever workspaces and channels the bundle applies to. New connectors, plugins, and skills are added on the **Claude's connectors** and **Skills and plugins** tabs.
- **Custom instructions** are standing guidance. Claude reads them in every session on the scope.
- **Model** picks the model that new sessions in the scope start on. The organization-wide choice is the **Model** row on the main Claude Tag page, and each workspace's and channel's page offers the setting too.

The model picker has a limit worth knowing. It lists the models your organization allows for Claude Code, with any that Claude Tag doesn't support removed. A model visible in Claude Code itself may therefore be absent from the list.